CMEK, a customer-managed encryption key on Claude Platform, has one exception tied to content preservation. When Anthropic preserves specific content beyond the standard retention window, which is rare, that content is re-encrypted outside your key. The purpose is to let the investigation continue independent of the key you manage. Access Transparency writes a `cmek_preserve` event to your Compliance API Activity Feed as your record of this key movement. Everything else that is retained for your organization stays under your customer-managed key.